**One job, one answer**

Each night, a serverless function at a regional food bank has to turn the day's delivery notes into a short summary. Kwame, the volunteer who maintains it, has been reading about generators and open sessions in the Claude Agent SDK and wonders whether he needs that machinery when nobody will ever reply.

He doesn't. A single-shot call fits a single task, and a serverless function is a typical case. In a single-shot call, the application passes one prompt string to `query()`, and the call ends after Claude answers it. Kwame puts his instruction and the notes into that one string.

The other mode, streaming input, keeps a session open for several messages. It is meant for applications that hold a conversation, such as a chat interface, or that attach images, interrupt a response, or switch the model or permission mode during the session.